**Entra asks for a client secret during Claude Desktop sign-in**

The Entra app behind the local Microsoft 365 connector is a public client app, and its registration needs **Allow public client flows** switched to **Yes**. While that option reads No, token requests that Claude Desktop on 3P makes through the OS identity broker get treated as confidential. Entra then rejects them with a message that the request body must contain client_assertion or client_secret, under the error code `AADSTS7000218`.